**Q: If signing out usually does nothing for a 401 in the Claude Office add-ins, when is it worth doing?**

It helps when the new sign-in changes something. In Claude for M365 on a third-party platform, one such case is new connection details: your IT team issued a new token, key, or URL, and a bootstrap endpoint can't apply it for you automatically. Another is Google sign-in on a Vertex AI connection configured with `gcp_base_url`. If the gateway's policy allows the user and the error continues anyway, signing in again obtains a new Google token.

Logging out deletes saved Outlook conversations in either case, so complete the token, group, app-assignment, and configuration checks beforehand.